**Claude Tag asked my coworker a follow-up question in our help channel. I know the answer. Do I need to @ it, and is it even allowed to be me who replies?**

You can reply, and no tag is needed. Once Claude Tag has responded in a thread, anyone in that thread can answer it without tagging it again. That includes the person who posted the request and the other people in the thread, such as you. So if Claude asked your coworker for a detail that was missing from the IT request, write the detail as an ordinary reply in the same thread, with no @Claude in it.